The Acme Insurance manual in the Claude Cookbooks file `cost_optimization/assets/policy_manual.md` is fictional sample content, and several of its parts deal with refusing claims and investigating fraud. It covers denial procedure, appeals and partial denials, and a fraud indicator scoring rubric that assigns points per indicator. Further parts list mandatory triggers for referral to the SIU, the unit to which suspected fraud is escalated, along with SIU handling rules. The manual also describes Examination Under Oath, a formal sworn examination of the insured, and coordination with the National Insurance Crime Bureau and law enforcement.